After asking about San Francisco's weather with a `get_weather` tool attached, a Python developer finds the call in the Claude API response as a content block: `{"type": "tool_use", "name": "get_weather", "input": {"location": "San Francisco, CA"}}`. The block's `name` identifies the tool, and its `input`, reached at `response.content[x].input`, carries the arguments. If the tool was defined with `strict: true` and the stop reason is `tool_use`, those arguments have been validated by strict tool use.